Gong and Zendesk play different roles in a Claude Cowork renewal risk audit. The Gong connector reads the last QBR (quarterly business review) and recent call sentiment for each account. Zendesk is optional and is added as a custom connector; once connected, it lets Cowork factor open and recently escalated support tickets into an account's risk score.